An online tutoring marketplace is about to move its lesson-plan generator to a Claude 5-series model. The calendar view breaks unless plans arrive as JSON with the agreed fields, so the developer first narrows the candidates among Opus, Sonnet and Haiku to models that can be held to a fixed shape.

The relevant Claude Platform feature is structured outputs, in which a JSON schema accompanies the request and Claude's response follows it. Seven 5-series models in those three families support it. The Opus models are `claude-opus-5-6`, `claude-opus-5-5` and `claude-opus-5`. The Sonnet models are `claude-sonnet-5-6`, `claude-sonnet-5-5` and `claude-sonnet-5`. The Haiku model is `claude-haiku-5-5`. With the Python SDK, the chosen ID goes in the `model` parameter of `client.messages.parse`, and the Pydantic class for a lesson plan goes in `output_format`.